"Think First, Act Second" is the core principle of the Debugging Guide for Autonomous Development, a prompt in the archived GitHub repository anthropics/riv2025-long-horizon-coding-agent-demo. Under that heading, the guide tells the demo's coding agent: "ALWAYS use the Think tool before attempting to solve any problem." The Think tool appears in the guide as a `[Think]:` block of written analysis. The guide's stated reason is that thinking is not overhead, and it calls thinking "an investment that prevents cascading failures."